**Setup errored on Docker Compose after I copied in our new CA. Before retrying, should I back up `data/own-ca/ca.crt` again?**

No. On a Claude Enterprise MCP tunnel with your own certificate authority (CA), the backup happens only before the first run of this command:

```bash
sudo install -m 0400 -o 65532 -g 65532 /path/to/ca.crt /path/to/ca.key data/own-ca/ &&
  docker compose run --rm -T setup
```

It overwrites the old CA's files in `data/own-ca/` before setup starts, so the directory now holds the new CA. The correct backup is the old `ca.crt`, read with `sudo cat data/own-ca/ca.crt` ahead of that first run and stored in your secrets manager with the old `ca.key`. Keep both until the old CA is revoked, because going back needs them.

To retry, fix the error and rerun the command from the deployment directory, on the first host if you added hosts.